Before approving anything, Kwame, an Owner at a consulting firm, used to scroll through the whole company collection to check whether someone had already built the same meeting-summary workflow.

Claude does this comparison for reviewers of skill and plugin submissions in Team and Enterprise organizations. When a submission resembles a skill or plugin the organization already has, a "Possible duplicate" tag appears beside it on the "Requests" tab of Organization settings > Plugins & skills. There is nothing to set up.

The tag is a hint. Kwame can still approve the submission, and the consultant who sent it never sees the tag, because only reviewers do. If he wants her to know about the overlap, he can mention it in a "Request changes" note.

Duplicate checks don't run for organizations with HIPAA, zero data retention, FERPA, or customer-managed keys.